**Two suspects in our harness: SDK objects re-serialized between calls, and a "stay concise" nudge that lives for one turn. How are they classified?**

Both break preserved thinking, the Claude API check on models such as Claude Fable 5.1 and Opus 5.5+ that requires the conversation before a `thinking` block to match what produced it. Both are also one-time fixes.

Drift from round-tripping messages through an SDK or your app's domain model is Tier 1, accidental. Nothing about the product needs the change, so remove the edit. The nudge that is injected on one turn and stripped on the next is Tier 2, fixable. Handle it with the append-only recipe, meaning a form in which nothing already sent gets changed or removed.